Before sharing her Claude Code mod with her game studio, Hana wants to know which of its hooks at gating sites lack error handling. She is also tired of guessing which color names her mod's drawing is allowed to use.

Claude Code 2.1.290 addressed both points. `claude plugin validate` now lists each hook that a mod registers at a gating site, together with whether that hook has a `.catch`. With `--json`, the list appears as `gatingHooks`, so Hana can read it from a script as well as by eye.

For the colors, the release added `ThemeKey` and `Color` types to the plugin hooks typings. With those types, her editor lists the theme colors that a mod's drawing can name, and she picks from the list.